Matching a blocked Claude request to the right entry in her scanner's log means guessing by timestamp, and a developer at a flooring contractor is tired of it.

Inference hooks (only for Claude Enterprise organizations) let the scanner label each denial. The verdict's `reference_id` field holds the server's own identifier for that evaluation:

```json
{
  "action": "deny",
  "reference_id": "scan_01HXPT4R9V"
}
```

Anthropic records the value on the denial's `inference_hooks_request_denied` compliance activity, where she can match it to her log. The end user never sees it. The field is a string or null, at most 50 characters long, drawn from `[A-Za-z0-9._:/-]`. It has to stay opaque, with no request content and no personal data. If the value is malformed, it is silently dropped and the `action` is still honored, so the block holds but the link to her log is lost.